A paralegal at an insurance company dreads setup interviews that make her retype the escalation chart her team spent weeks writing. It already sits in a shared document.

The cold-start-interview skill in Anthropic's regulatory-legal plugin (claude-for-legal repository) tells Claude to assume the answer exists somewhere. When a question asks for something probably written down already, such as a company description, playbook, escalation matrix, style guide, handbook, jurisdiction list or matter portfolio, Claude is to ask for a link or a paste before asking her to type it from memory. For anything longer than a sentence, the default ask is: "Paste a link or a doc, or give me the short version." The skill's reasoning is that an interviewer who makes people re-type what they have already written has failed the first job of an interviewer. She can paste the escalation chart as it stands.